# A Conversation About When Claude Tag Bundles Fit

Two engineers at a Claude Enterprise organization were planning a rollout with the Claude Tag API, which is in beta.

**Priya:** Three release channels in Slack need Claude to reach the same repository and issue tracker. Do I configure each one separately?

**Tomás:** That case is what a Bundle is for. A Bundle is access collected under one name, things like connectors, repositories, plugins, credentials, and domains. You can add instructions for Claude, but they're optional. Attach it to a channel or workspace, and Claude can work with the team's tools in that place.

**Priya:** So one Bundle and three attachments?

**Tomás:** Yes, and each attachment is called a Bundle target. A channel target lets Claude use the Bundle in that channel. You would end up with three targets.

**Priya:** Why not attach once to the workspace?

**Tomás:** You can, if you want it everywhere. A workspace target makes the Bundle usable across the workspace, in public channels as well as private ones. For three specific channels, that reach is wider than you asked for.

**Priya:** Is sharing access the only reason to choose Bundles?

**Tomás:** There are four situations. One is yours: the same access in several channels or across a workspace. The second is granting teams their tools from a pipeline. The third is needing to take back access you gave a channel or workspace. The last is needing to update the instructions for a set of tools.

**Priya:** The third applies to us as well. Those release channels wind down after launch, and I'll want to detach the Bundle from each.